`Plugin name "<name>" is not kebab-case` is a warning that `claude plugin validate` prints under `plugins[N] plugin.json → name` when it checks a Claude Code marketplace. Kebab-case here means a name made of lowercase letters, digits, and hyphens, such as `my-plugin`. The claude.ai marketplace sync requires that form, so the fix is to rename the plugin accordingly.